**Three listing checks before offering Continue with Claude**

Published status, a single server address, and the right listing type are the three things to confirm on a connector's listing before offering **Continue with Claude**, the beta option for signing up while adding the connector. An unpublished listing falls short, and so does one with several server addresses. As for the type, Community isn't accepted; what the feature calls for is a Verified listing for that connector.